Giving a Claude Code self-hosted runner's orchestrator time to wrap up on SIGTERM became possible in version 2.1.299, released October 14, 2026. The orchestrator ceases polling and allows its in-flight poll and running spawn hooks a set number of seconds, at most, to complete. That number is passed to `claude self-hosted-runner orchestrator` with the `--shutdown-drain-sec` flag.